**Log shows "Answer to lookup_order refused" in the middle of a Claude Managed Agents workflow job. Should I abort when that happens?**

No, carry on. That line means the server answered a `user.custom_tool_result` (your reply to a custom tool call) with a 400. In Claude Managed Agents (beta), each agent works in its own thread, and the server can refuse an answer that arrives after it archived the thread that made the call. A client following dynamic workflow runs logs the tool's name and `error.message`, then reads the next event. In Python:

```python
try:
    client.beta.sessions.events.send(
        session.id,
        events=[{
            "type": "user.custom_tool_result",
            "custom_tool_use_id": event.id,
            "content": [{"type": "text", "text": result}],
        }],
    )
except anthropic.BadRequestError as error:
    print(f"Answer to {event.name} refused: {error.message}")
```

The loop still stops only at an `end_turn` idle with no run open, or at `session.status_terminated`.